Yesterday Mei opened a pull request for a data pipeline refactor, and two senior colleagues have already read it line by line. She doesn't want another review. She only wants help with their comments and a failing check. She also has a second change, just finished, that nobody has looked at.

Claude Code has a command for each case. For the open pull request she types `/steward`, which skips the review. For the freshly finished change she types `/ship`, which opens a pull request if the branch has none, has Claude review the change, and has Claude work on feedback and failing checks.

Mei runs both commands in her local clone. Both run inside her Claude Code session, so the work they do counts toward her plan's usage or her API billing.